Both `extraBodyParams` and `extraHeaders`, options of `RequestOptions::with()` in the Anthropic PHP SDK, win when they match something already in the request. A body key replaces the whole documented parameter, nested values included. A header replaces the existing one, even a header the SDK sets by default. Some headers are exceptions: for example, the SDK sets `Authorization` itself when the client's token comes from a CLI sign-in or Workload Identity Federation. Here the extra value replaces `maxTokens: 1024`:

```php
$message = $client->messages->create(
    maxTokens: 1024,
    messages: [['role' => 'user', 'content' => 'Hello, Claude']],
    model: 'claude-opus-5-6',
    requestOptions: RequestOptions::with(extraBodyParams: ['max_tokens' => 2048]),
);
```